# Syracuse University's Claude Rollout: Two Problems, Two Responses

Syracuse University is a private research university in New York with more than 20,000 students. In October 2025, according to Anthropic's Claude Enterprise case study, it issued a Claude license to every student, faculty member and staff member as part of a university-wide digital transformation. The university concentrated on training, governance and bringing AI into the classroom. In parallel, its data and AI team started building custom applications on Claude's models, connected to institutional data, to support advising, fundraising and operations.

Each half of the rollout had its own obstacle. The adoption challenge was convincing faculty that AI belonged in the classroom. The data challenge was preparing decades of institutional information so that Claude could work with it. Jeff Rubin, Senior Vice President and Chief Digital Officer, had taught at Syracuse for 30 years and wanted to change a lecture model that had stood largely unchanged for over a century. Its problem, he said, is reaching every student where they are: "You can't individualize it."

On the adoption side, Syracuse launched voluntary AI workshops, which regularly draw 200 to 500 participants per session. It also created Communities of Practice, open forums where faculty and staff discuss concerns from academic integrity to mental health. Rubin said people focus so much on students that they forget "we've got to educate the educators."

On the data side, building the university's Claude-based agentic platform proved the straightforward part, and readying the data did not. Few people fully understand the data relationships and rules that have accumulated over decades. The team led by Andrew Joncas, Assistant Vice President of Enterprise Data and AI, recorded departmental meetings in which staff debated the rules governing their own data, then fed the transcripts into Claude so it could learn the governing logic.